Should an application filter Claude's old reasoning out of the history before each call? The Claude API doesn't require it, because every model applies its own default about which returned thinking blocks stay in context. A developer may still want a model to keep more than its default, or less. The feature for moving either way, which also applies to progress updates, is thinking block clearing.